`_meta` is where some MCP client libraries send OpenTelemetry trace context to an MCP server. During an MCP tool call made by the Anthropic SDK, the current span is the SDK's tool span, so a server that reads this context can attach its own spans to your trace beneath that tool span. Two libraries send it: the Python `mcp` package from version 2.0 and the C# `ModelContextProtocol` package. The MCP SDKs for TypeScript, Go, Java, Ruby, and PHP don't send it on their own.